During a long planning session, an event coordinator chats with an assistant that Marek built for her agency. Midway through, a colleague switches on a new venue-booking function on the back-end server. The assistant carries on unaware, and the coordinator has to start a fresh chat to use it.

Marek connects the assistant to that server through the Model Context Protocol (MCP). One benefit of MCP notifications is real-time collaboration: they enable responsive AI applications that adapt to changing contexts. They are event-driven, meaning the server decides when to send them based on its internal state changes. With protocol version 2026-07-28, Marek's client opens a long-lived stream using `subscriptions/listen` with `"toolsListChanged": true`, and calls `tools/list` when `notifications/tools/list_changed` arrives. This requires a server that declared `"listChanged": true` in its tools capability. Delivery isn't guaranteed, so he adds polling too.